**How to create a self-hosted sandbox for Claude Managed Agents**

To have Claude Managed Agents execute tools in an environment that you configure, you create a self-hosted sandbox. Anthropic introduced this option in public beta for API accounts on May 19, 2026. Creating one starts in the Claude Console, and the place to do it there is the Environments page.